**Verifying an Okta SSO/SCIM email fix for Claude**

Verification of an Okta SSO/SCIM email fix, for Enterprise plans and Console organizations using SCIM provisioning, comes after the mapping change and any cleanup. Sample some provisioned people and confirm that their email in the provisioning log matches the format SSO sends. Ask an affected person to clear browser cookies for claude.ai and log in via SSO; they should arrive directly in the organization's workspace without error. If login still fails, look for rogue free organizations or ghost accounts (seats provisioned with the wrong email).